The `review-pr` command of the pr-review-toolkit plugin suggests three points in a development workflow for running it. Before committing, run this and fix any critical issues:

```
/pr-review-toolkit:review-pr code errors
```

Before creating a PR, stage all changes, run the full review below, address all critical and important issues, and run specific reviews again to verify:

```
/pr-review-toolkit:review-pr all
```

After PR feedback, make the requested changes, run targeted reviews based on the feedback, verify that issues are resolved, and push the updates.